Setting a thinking budget by hand with `budget_tokens` is the extended thinking mode of earlier Claude models. Claude Mythos 5.1 works another way, because the amount of thinking is left to the model and guided through the effort parameter. The name for this behavior is adaptive thinking, and for Claude Mythos 5.1 (`claude-mythos-5-1`) it is listed as always on.